Every month, an engineering manager named Olu reports how many new agents his department set up on AWS. His script downloads the entire list and then throws away everything outside the month, which takes more requests as the list grows.

The List Agents endpoint of Claude Managed Agents on Amazon Bedrock (beta) can do that filtering itself. Two optional query parameters, both in date-time format, bound the creation time. `created_at[gte]` returns agents created at or after the given time, and `created_at[lte]` returns agents created at or before it. For March 2026, Olu sends:

```
GET /anthropic/v1/agents?created_at[gte]=2026-03-01T00:00:00Z&created_at[lte]=2026-04-01T00:00:00Z
```

Both bounds are inclusive. An agent created exactly at `2026-04-01T00:00:00Z` matches this March query and would also match an April query that starts at that instant, so Olu should count such an agent only once. Either parameter can also be used alone for an open-ended range.